# The MCP Skills Extension: Scope and Standing

SEP-2640, titled "Skills Extension", is a Model Context Protocol (MCP) proposal on the Extensions Track. It was created on 2026-04-23 on behalf of the Skills Over MCP Working Group and has reached Final status. A Final SEP is kept as a historical record of the design as it was accepted. Protocol changes made after finalization do not appear in it, so the current MCP specification and its changelog are the authority on requirements.

The proposal describes a convention for delivering Agent Skills through MCP. A *skill* is a directory of files, at minimum a `SKILL.md`, that gives an agent structured workflow instructions. The extension carries skills on the Resources primitive that MCP already has. Every file inside a skill directory becomes an MCP resource, conventionally under the `skill://` URI scheme. A skill is identified by its URI, and a client may read it directly at that address:

```
skill://git-workflow/SKILL.md
```

The extension's scope is narrow: it defines the transport binding, meaning how skill files travel over MCP, and nothing about what a skill looks like. Four matters belong entirely to the Agent Skills specification:

- the directory structure
- the YAML frontmatter
- the naming rules
- progressive disclosure, the model that governs how hosts stage skill content into context

SEP-2640 neither redefines that format, nor constrains it, nor adds to it. When the Agent Skills specification is revised, the revision applies automatically to skills served over MCP. An author with a question about frontmatter therefore consults the Agent Skills specification, while a question about how a file is addressed on a server falls under the MCP extension.